"Which chain lube suits wet weather?" is a simple question, yet a bike-repair assistant now searches its manuals along several threads before it answers. The change came with a switch to Claude Opus 4.6. The prompt still holds lines written to push an older model into using its search tool.

Claude Opus 4.6 explores more up front than previous models, especially at higher `effort` settings. That work often improves the final result, but the model may gather extensive context or chase several research threads unprompted. Three adjustments apply:

1. Swap blanket defaults for targeted guidance. "Default to using [tool]" becomes "Use [tool] when it would enhance your understanding of the problem."
2. Delete over-prompting such as "If in doubt, use [tool]", which causes overtriggering. Tools that undertriggered on earlier models are likely to trigger appropriately now.
3. If Claude remains overly aggressive, lower `effort` as a fallback.